**Q: If I have Claude audit my eval with the eval-audit-and-sweep skill, is it going to hand me a list of orders? I made some of those choices on purpose.**

The skill tells it not to. In Anthropic's cwc-workshops repository, `references/audit.md` instructs Claude to frame its report as observations and suggestions, preferring phrasings like "you might consider…" or "something worth looking at is…" over "this is wrong" or "you must change this." For each finding, Claude is to state what it observed, why it might matter and one concrete change that would address it, then let you decide. The stated reason matches your situation: the person who built the eval almost always has context Claude lacks, such as a constraint, a deadline or a deliberate tradeoff.